**I marked a customer's user profile as eligible for EFS. They're in now, right?**

Not yet. The mark is your part, and Anthropic still approves or declines it. For Enterprise Frontier Safeguards (EFS) on customer traffic, which is in beta, the order on paths where customers must be eligible is this: you check the customer's eligibility on your own systems, you mark their user profile as eligible, and Anthropic then decides. A user profile is the API record that lets Anthropic tell one customer's requests apart from yours and from other customers'.

One exception exists. If Anthropic told you that your customers apply to it directly, you skip both the check and the mark. Special cases are handled by the customer eligibility rules.